Changing the analyst's name, model or system prompt without ending up with two agents means avoiding a second `npm run setup`, which would create a duplicate. In the Chat SDK × Claude Managed Agents quickstart, the edits go into `setup/agent-config.ts` and are then published as a new version of the agent that already exists, using `agents.update`. Only new chats pick up the latest version; running sessions stay on the one they are pinned to. The script that performs the push is:

```bash
npm run update-agent
```